Analysts at a marketing agency are tired of approving the same harmless lookup many times a day in Claude Desktop on 3P. The tool belongs to a plugin's MCP server that Claude Code runs. Their administrator, Dele, sets its `permission` to `allow` in `orgPluginSettings` (since version 1.8089.0):

```json
{ "toolName": "lookup_campaign", "permission": "allow" }
```

On such a server, `allow` removes the prompt only in the Claude tab, in Manual mode. Users are still asked in Code, and also where a device's own Claude Code settings replace the plugin server lists. A wildcard `ask` or `blocked` outranks the `allow`.

The reach is wider than one plugin. The `allow` covers that name in every plugin from `allowedPluginMarketplaces` (the configured plugin marketplaces), at any address that `allowedPluginMcpServers` admits. Dele checks whether other marketplace plugins use the same name before he deploys the change.